**Q: Our team points `ANTHROPIC_BASE_URL` at a gateway. My understanding is that Claude Code's `/model` picker always lists the gateway's models automatically. Correct?**

That was true only for versions 2.1.126 through 2.1.128. Claude Code 2.1.126 made the `/model` picker list models from a gateway's `/v1/models` endpoint when `ANTHROPIC_BASE_URL` points at an Anthropic-compatible gateway, and in those versions the discovery happened automatically. Version 2.1.129 changed it to opt-in. From that release, you turn on gateway model discovery with an environment variable:

```bash
export CLAUDE_CODE_ENABLE_GATEWAY_MODEL_DISCOVERY=1
```

With that variable set, the `/model` picker again draws on the gateway's `/v1/models` endpoint.